**Giving the Claude Managed Agents database a role and a password**

The PostgreSQL database that Docker Compose starts for self-hosted Claude Managed Agents is configured with a role name and a password. The quickstart uses `cma_server` as the role and fills in the password with the output of `openssl rand -hex 32`. A missing role name is fatal at startup, since the stack doesn't start without one. In `.env`, the password is assigned to `CMA_PG_PASSWORD` and the role to `CMA_PG_USER`.